**Seeing Claude Code's approach before any work starts**

For a complicated task in Claude Desktop's Code tab, it helps to have Claude map out how it will proceed before it changes anything. The permission mode for this lets Claude investigate the project, reading files and running commands, and then hands you a proposed plan. After approving it, move to Manual or Accept edits, two other permission modes, for the execution. This planning stage is the **Plan** mode, written `plan` in settings.